**I fixed the bucket an hour ago, so why is it still unhealthy?**

The health reading for a customer-owned storage bucket on the Claude API usually changes only once the next daily check passes, so a recent repair often isn't visible yet. Waiting for a recovery webhook is unreliable, because `external_storage.recovered` (Claude API organization webhooks, beta) might never come. Fetch the bucket again through the Admin API instead. After it shows as passing, send word to your Anthropic account team: they can then determine whether data from the failure period has to be recovered by Anthropic. The value to watch for is `status.healthy` at `true`.